After a frustrating session, game developer Halvard answers Claude Code's feedback survey and is offered the option to share his transcript. He thinks his project instructions contributed to the trouble, and he wonders whether they travel with the conversation.

Claude Code 2.1.224 changed the feedback-survey transcript share to include them. With the user's consent, the share now also uploads the model settings of the last request: the system prompt, the tool definitions and the model parameters. The system prompt includes the user's `CLAUDE.md` instructions, so Halvard's project instructions are part of the upload if he agrees.

Two details qualify this. Secrets are redacted as before. If the share is too large, these added fields are dropped first, so an oversized share may go without the settings that Halvard hoped to include.